**Default access: where to find it**

**Default access** is the menu item an Owner uses to set organization-wide access to a member's published skill or plugin on Claude Team and Enterprise plans. To reach it, the Owner goes to **Organization settings > Plugins**, finds the published copy (the one not marked **Member**), and opens the menu at the end of its row. Organizations with one **Plugins & skills** page use the **Inventory** tab of that page for this step.